Mei is preparing a request for a new discussion space on a Model Context Protocol (MCP) topic. Her draft is a page of enthusiasm about why the topic matters, and she suspects that reviewers need different information.

For an MCP Interest Group (IG), a group that collects problems through discussion, SEP-1302 (a proposal created on 2025-08-05) gives a creation template to fill out in the #wg-ig-group-creation Discord channel. It asks for five things:

- Facilitator(s), the informal role that shepherds or speaks for the group
- Maintainer(s), official representatives from the MCP steering group, which are optional
- Potential overlap with other IGs
- How this IG differentiates itself from related IGs
- The first topic to discuss

Mei can restructure her draft around these items. SEP-1302 is Final and historical, so later changes are not included in it.